**My AI bug hunter buries me in null derefs and failed asserts. They're real crashes, but nobody on the team cares. What should I change in the prompt?**

Add a quality-tier rubric: a block that says which crash classes to submit and which to read past. In the Claude Cookbook vulnerability detection agent, built with the Python Claude Agent SDK and `claude-opus-4-7`, that rubric is the most important part of the find prompt. Without one, LLM vulnerability hunters report every null-pointer dereference and failed assertion they can find, and those crashes are almost never exploitable.

The rubric directs the agent to submit classes such as heap and stack overflows, use-after-free and controlled-address writes, and to treat the weaker crashes as signposts. This one block accounts for most of the difference between a report a security engineer acts on and one they ignore.